**Q: Our team has years of older studies sitting in a knowledge base. Can `/research-synthesis` use those, and can it put the new report there too?**

The skill covers both, provided a knowledge base connector is connected. In the skill file of Anthropic's Design plugin (repository anthropics/knowledge-work-plugins), that connector appears as the placeholder `~~knowledge base`. When it is available, the skill tells Claude to search for prior research studies and findings, so that the new results have something to be compared against. It also tells Claude to publish the synthesis to your research repository. To see which tools are connected, the skill directs you to the plugin's CONNECTORS.md file.